**`context_token_threshold` at 5,000: measured effect on input tokens**

`context_token_threshold` is the optional field of `compaction_control` that sets the token count at which SDK-based compaction replaces the conversation history with a summary. It is passed to `client.beta.messages.tool_runner` in the Anthropic Python SDK (0.74.1 or later). A Claude Cookbook tutorial dated November 24, 2025 set it to 5,000 for a support-ticket agent. Input was 4,934 tokens on turn 16; the first compaction followed, and turn 17 took 1,774 input tokens. Server-side compaction is the recommended approach on Opus 4.6.

```python
compaction_control={
    "enabled": True,
    "context_token_threshold": 5000,
}
```